An online tutoring platform books many Zoom lessons, and some stored lesson records have stopped updating. Tomás, who maintains the integration, needs a way to find the stale records and refresh them.

An example scheduler for this appears in "Distributed Meeting Creation and Event Processing with Fallbacks", a reference in the Zoom plugin in the GitHub repository anthropics/knowledge-work-plugins. Its function `reconcileLaggingMeetings` detects lag by asking the state store for meetings that have fallen behind:

```ts
const lagging = await deps.stateStore.listLagging(5 * 60_000, 250);
for (const item of lagging) {
  await deps.reconcile(item.meetingId, item.hostUserId);
}
```

The first argument, `ageMs`, is an age of 5 minutes in milliseconds. The second, `limit`, caps the result at 250 meetings. Because each `reconcile(meetingId, hostUserId)` call is awaited inside the loop, the lagging meetings are handled one after another rather than in parallel.